No team and no programming experience stood behind the stress management app Respiro, which was built with Claude Code. Its creator had spent ten years in project management and had shipped no code before February 2026, when the Built With Opus 4.6 Claude Code Hackathon prompted him to start a project. Anthropic's May 1, 2026 profile identifies him as Kostiantyn Vlasenko, who is based in Kyiv and works as a project manager at Mythical Games.